Agent view is the Claude Code screen for managing background sessions. It is in research preview and opens with `claude agents`. When you type a prompt into its dispatch input and press `Enter`, the new session runs by default in the directory you opened agent view from. Other targeting methods change this: mentioning a repository with `@<repo>` runs the session there, and when the list is grouped by directory the prompt goes to the selected row's directory.